**Not starting from zero with a new model**

A retired teacher writing a family memoir has moved to a newer Claude model because the previous one was retired. She keeps a note on her desktop that says she likes short replies, gentle edits and British spelling, and she pastes it at the top of every chat.

Two Claude capabilities fit her situation: memory, and letting Claude search past chats. After a model transition, enabling memory and allowing Claude to search earlier conversations can help the new model learn a user's preferences and communication style and adapt to them immediately.

She can enable memory, allow past-chat search, and then continue the memoir to see how the new model responds. These tools help with adaptation, but Anthropic notes that such strategies aren't perfect and can only go so far toward replicating the experience of one particular model.